An IT administrator, Farah, configured her organization so that Claude starts by asking developers before it acts. Sitting beside a colleague, she sees `⏵⏵ auto mode on` at the bottom of his terminal and wonders whether her setting failed.

It worked as designed. In Claude Code, a managed `permissions.defaultMode` chooses only the permission mode that terminal sessions start in. Developers can still switch those sessions to auto mode, in which a classifier model reviews actions instead of the person. Removing auto mode takes a separate key. Farah sets `permissions.disableAutoMode` to `"disable"` in managed settings:

```json
{
  "permissions": {
    "disableAutoMode": "disable"
  }
}
```

With auto mode turned off this way, a session whose flag, settings file, or built-in default selects `auto` starts in Manual mode instead.